**Since the editing happens on Anthropic's side, isn't Claude's context editing basically a black box?**

No, the Claude API tells you what it cleared. Context editing (beta, header `context-management-2025-06-27`) removes old thinking blocks or tool results before the prompt reaches Claude, and the response describes the outcome in a field named `context_management`. Inside it, the `applied_edits` array has one object for each edit that was applied. The object's `type` names the strategy, and the remaining fields give statistics on how much content and how many input tokens were cleared.

```json
"context_management": {
  "applied_edits": [
    {
      "type": "clear_tool_uses_20250919",
      "cleared_tool_uses": 8,
      "cleared_input_tokens": 50000
    }
  ]
}
```

This response fragment says that tool result clearing ran, removed 8 tool uses and freed 50,000 input tokens.